**Controlling how a Claude report looks**

When a report has to look ready for an executive team, the Claude.ai user can describe the appearance in the prompt. Useful things to spell out include a clear visual hierarchy, color accents used strategically, and proper whitespace. Finer choices can be stated too: serif typefaces, an information-dense layout with tight spacing, PNG charts that don't look pasted in, and an instruction such as "Opt out of using your default styles." The shorthand to ask Claude for is "professional design" or "sophisticated formatting."